**Retrying a project `404` in the project tags beta**

A `404` for a project from the Claude Admin API's project tags endpoints (beta) is worth retrying in exactly one case: the project was created moments ago. Such a project can return `404` for a short time, and sending the request again resolves it. The SDK doesn't retry this error, so your own code must resend. Don't retry any other `404` error for a project.